A marketing analytics dashboard on Claude Fable 5 runs several slow campaign reports in parallel. The developer gave Claude a tool for messaging the user and answers wait calls with the recommended wording. Occasionally a summary still fails to reach the screen, and he wonders what he broke.

Possibly nothing. With async tool calls on the Claude API, two measures help an application receive Claude's reply or report: a send-to-user tool, which sends the user a message, and the text recommended for answering a call to the `wait` tool. They raise the odds without giving a guarantee, because Claude can still write text and then call `wait`. On some models, text before a tool call can come back as a `thinking` block, empty at the default `thinking.display`.

His model matters too. The recommended text helps less on Claude Fable 5 than on the other models.